**Handover memo: how our review bot uses Claude Managed Agents**

Welcome to the project. The bot is written with the Python SDK, where Managed Agents lives under `client.beta`, and it works in three stages.

Setup runs once. It calls `client.beta.agents.create(name="Code Reviewer", model="claude-opus-5-6", system="You are a senior code reviewer.", tools=[...])` and stores the returned ID. That one `tools` list holds the built-in `agent_toolset_20260401` entry together with our `"type": "custom"` entries. Please keep this call out of the request path.

Each review then gets a session. Newcomers often search the agent definition for the repository and find nothing, because the repository belongs to the session. We pass `client.beta.sessions.create(...)` the `agent`, an `environment_id`, `async_tools={"type": "enabled"}`, a `title` and a `resources` list that contains a `github_repository` entry.

The last stage is the request itself, and order matters. The event stream carries only what happens after it opens, so we open it first and send inside it:

```python
with client.beta.sessions.events.stream(
    session_id=session.id,
) as stream:
    client.beta.sessions.events.send(
        session_id=session.id,
        events=[
            {
                "type": "user.message",
                "content": [{"type": "text", "text": "Review the auth module"}],
            }
        ],
    )
    for event in stream:
        ...  # process events
```

Notice that the message text sits in a list of content blocks. Notice too that `events` is a list of dicts identified by `type`. Should you add a job that kicks off with `user.define_outcome`, the event for one deliverable graded against a rubric, it travels through this same `client.beta.sessions.events.send` method.